**So once someone finishes the 12 weeks, they automatically get the Claude Frontier Deployed Engineer title?**

No, completing the time isn't enough. In Anthropic's Frontier Deployed Engineer Residency, part of Claude Frontier Academy, residents who have finished the 12-week residency are assessed on a final practical, and that assessment is how they earn the final badge, Claude Frontier Deployed Engineer. It is the second of two badges; the first, Claude Resident Engineer, goes to those who pass the graded scenario on day four of the opening intensive. Anthropic expects to award the first Claude Frontier Deployed Engineer badges in early 2027.